**`not_ready` from the readiness check on self-hosted Claude Managed Agents (Docker Compose). How do I tell what's wrong?**

Read the rest of the answer. It contains individual checks, each with a state, and the check whose state is `failed` names your problem. Two to know:

- `upstream` failing means the Claude API rejected your Claude API key, which is the `ANTHROPIC_API_KEY` value in `.env` unless your shell also sets that variable.
- `database` failing means the database rejected the server's login or an open connection to it broke; `docker compose logs -f cma-server` shows which one.

Don't confuse this with `degraded`, a different readiness answer with its own causes.